Subagent inheritance in the Claude Agent SDK means a subagent takes its permission mode from the main session when that session is in `plan`, `acceptEdits`, `auto`, or `bypassPermissions`. The subagent's own setting gives way in those cases. With a main session in plan mode, a subagent whose `AgentDefinition` specifies `permissionMode: "acceptEdits"` runs in plan mode anyway. Plan mode extends to defined subagents so that delegating work can't bypass the review of the plan.